**My MCP server entry only has a URL, and Claude Code complains "command: expected string". I don't have a command. What does it want?**

That message was misleading. The real problem is that the MCP (Model Context Protocol) server config has a `url` field but no `type` field. Add the type to the server's entry:

```json
{
  "type": "http",
  "url": "https://example.com/mcp"
}
```

Claude Code 2.1.202 (July 6, 2026) improved this error. For a config with `url` and no `type`, it replaced "command: expected string" with a clearer message that suggests `"type": "http"`. If you still get the old wording for this mistake, run `claude --version` to see whether your install predates 2.1.202.